To take a single plugin away from Claude in Slack with Python while keeping the rest, fetch the current IDs, filter one out, and submit what remains. Anything missing from the submitted list is removed, and the response carries the list as it now stands. The Anthropic Python SDK does this on a Claude Tag Bundle (the `capp_` object that loads plugins) through `client.beta.organization.claude_tag.bundles.plugins`, part of the Claude Tag API, which is in beta and limited to Claude Enterprise.

```python
client = anthropic.Anthropic()
bundle_id = "capp_011CZkZjLP1cWxj5EtMmdgbq"

current = client.beta.organization.claude_tag.bundles.plugins.retrieve(bundle_id)
keep = [p for p in current.plugin_ids if p != "plugin_01Hq3vX8kZcN2mB7pR4tY9wL"]

result = client.beta.organization.claude_tag.bundles.plugins.update(
    bundle_id, plugin_ids=keep
)
print(result.plugin_ids)
```